**Q: I assumed the extra header from `customHeadersHelper` only goes out at login, and only to our Claude apps gateway. Is that right?**

Both assumptions are wrong. When `customHeadersHelper` points to a script that prints a header for the proxy in front of your Claude apps gateway, Claude Code (v2.1.341 or later) sends that header in four situations: signing in, renewing the sign-in, fetching settings, and calling a model. The header also isn't confined to the gateway. If a developer selects a cloud provider such as Amazon Bedrock, that provider receives the header too. The exception in the other direction is Claude Desktop: sessions connected through `bootstrapUrl` don't send it.